**Choosing a messaging tool in the LetsBot connector for Claude**

LetsBot, a platform for managing WhatsApp Business, is offered in the Claude marketplace as a connector: an integration that supplies Claude with tools for acting on a LetsBot account. Its tagline there reads "Manage your Letsbot conversations and get smart reports." Thirteen of the connector's tools concern messages, and their names divide them by two questions.

**First question: does the action refer to an existing message?**

If it does, three tools handle responding to messages and passing them on:

| Goal | Tool |
|---|---|
| Answer a message | `reply_to_message` |
| React to a message | `send_reaction` |
| Pass a message along | `forward_message` |

Although `send_reaction` shares its prefix with the sending tools, it belongs with the tools for responding.

**Second question: if the message is new, what does it carry?**

Ten tools each send a different kind of message:

| Content | Tool |
|---|---|
| Text | `send_text_message` |
| An image | `send_image` |
| A video | `send_video` |
| Audio | `send_audio` |
| A file | `send_file` |
| A location | `send_location` |
| A contact card | `send_contact_card` |
| A template | `send_template` |
| Buttons | `send_buttons` |
| A list | `send_list` |

The text tool is the only one of the ten whose name ends in `_message`. The other nine consist of `send_` followed by the type of content, so a video goes out through `send_video` and a contact card through `send_contact_card`.